**Which compliance event fires when somebody makes a new artifact in Claude, and how do I identify the artifact?**

The type is `claude_artifact_created`, returned as a `ClaudeArtifactCreated` object by the Compliance API's `GET /v1/compliance/activities`. It records that an artifact was created. The `claude_artifact_id` string holds the new artifact's tagged ID, which looks like "claude_artifact_01HX...". Alongside it the record has an `actor` and the optional common fields `id`, `created_at`, `organization_id` and `organization_uuid`. To list only creations, filter like this:

```
GET /v1/compliance/activities?activity_types[]=claude_artifact_created
```